**Citations in Claude web search**

Claude's web search, which Anthropic launched on March 20, 2025 with Claude 3.7 Sonnet, attaches direct citations to answers that use online material. Whenever Claude incorporates information from the web into a response, it cites where that information came from. Anthropic's stated reason is that users can then easily fact-check those sources for themselves.